**Prompt engineering and prompt evaluation**

Prompt engineering and prompt evaluation are the two concepts a developer needs in order to build reliable AI applications with Claude. Prompt engineering supplies techniques for writing better prompts. Prompt evaluation measures how well those prompts actually work. The first covers the craft of writing and the second covers measurement, so a good prompt draft is only the beginning of the work on a Claude application.